It would be natural to guess that the text chunks numbered 9906 and 9907 mean similar things, but they are unrelated and only happen to sit side by side in the vocabulary list. A language model such as Claude therefore cannot read similarity from the numbers, which are called token IDs. It requires a separate representation of meaning, and that role is filled by a multi-dimensional score per token known as an embedding.